**Q: I'm wiring our alerting system to start a Claude Code routine over HTTP. What comes back when the call works?**

A routine is a saved Claude Code on the web configuration (a prompt, repositories and connectors), and a POST to `https://api.anthropic.com/v1/claude_code/routines/{routine_id}/fire` starts a new run of it. Success is `200 OK` with three string fields:

```json
{
  "type": "routine_fire",
  "claude_code_session_id": "session_01HJKLMNOPQRSTUVWXYZ",
  "claude_code_session_url": "https://claude.ai/code/session_01HJKLMNOPQRSTUVWXYZ"
}
```

`type` is always `routine_fire`, `claude_code_session_id` identifies the session created for this run, and `claude_code_session_url` links to that session. The request returns once the session exists, so the body contains no session output. The endpoint is experimental, so this shape might change, and calling it requires a Pro, Max, Ultra, Team, or Enterprise claude.ai account with Claude Code on the web enabled.